**`marketplace_sync_manifest_not_found`**

`marketplace_sync_manifest_not_found` is the value of `manifest_error_code` in the example report for Validate Plugin Marketplace Archive, the Claude API endpoint that checks a zipped plugin marketplace. It appears there with a plugin count of zero and a failed result:

```json
{
  "manifest_error_code": "marketplace_sync_manifest_not_found",
  "total_plugin_count": 0,
  "valid": false
}
```

The snippet omits the report's other fields. `manifest_error_code` is a stable identifier for `manifest_error`, and more codes may be added. The endpoint serves Claude Enterprise organizations only, and organizations with HIPAA readiness enabled are excluded.